**Adding a tool discovered after a Claude conversation has started**

When a new tool turns up mid-conversation, the platform's beta header support decides how to give it to Claude while keeping earlier thinking valid. One route appends the tool as the last entry of `tools`, marked `defer_loading: true`, which isn't counted as a change. The application then offers it by name under `mid-conversation-tool-changes-2026-07-01`. That route is for platforms lacking the other one: putting the definition in a system message's `tool_addition` block, which also covers a tool with a changed schema. Its header is `inline-tools-2026-09-15`.